Marisol runs a tabletop game night and writes a little code on the side. She wants her coding agent to produce real dice rolls from a random number generator, and she assumes that teaching it a new ability means building a plugin project with many files.

Agent Skills ask for much less. An Agent Skill is a folder containing a file named `SKILL.md`, and a working skill can consist of that one file alone. The `roll-dice` example skill is a single file of under 20 lines: a `name`, a `description`, and instructions for running a random-number command in the terminal.

In VS Code with GitHub Copilot, which looks for skills in `.agents/skills/` by default, Marisol creates exactly one file in her project:

```
.agents/skills/roll-dice/SKILL.md
```

The folder `roll-dice` with `SKILL.md` inside it is the complete skill.